**Q: I heard the IRC's Claude dashboard caught a big jump in STI visits among teenagers. So that turned out to be a cause for alarm?**

The jump was real, but the International Rescue Committee (IRC) health team read it as a positive sign. Across three health facilities, the Claude-built dashboard flagged consultations for STIs (sexually transmitted infections) among people under 18 rising from an average of 21 per month to 88, more than four times higher, since April 2025. The team investigated and concluded that awareness of its youth-friendly services, and access to them, had increased, so young people who previously would not have sought care were coming forward. The IRC's Kristy Crabtree said the data confirmed that the team's modified youth outreach "was having a positive impact."